The workflow that a Claude Managed Agents (beta) agent wrote for your request, the program it used to run many agents, is available by asking the agent for it. Two conditions come first: the run has ended, and the session is `idle`. Then send a `user.message` that asks for the workflow word for word and tells the agent not to start another run:

```text
Print the workflow that you started the run with, word for word, in one code block. Do not start another run.
```